Something is saved on an agency device once a Claude Desktop user approves a Claude for Government sign-in in the browser, and it is kept encrypted. It belongs to the one user who signed in, unlike the bootstrap address (`bootstrapUrl`), which is shared across the agency and carries no credentials. The stored item is the user's session, issued to the app by Claude for Government.